**How to get started with the Elixir LS plugin in Claude Code**

The Elixir LS plugin links Claude Code to ElixirLS, a language server that analyzes Elixir code. Setup is mostly a matter of meeting the prerequisites.

**Step 1. Confirm the prerequisites.** Both Elixir and Erlang must be installed on the machine.

**Step 2. Install ElixirLS.** There are three routes: Homebrew, Nix, or a build from source. With Homebrew the command is:

```
brew install elixir-ls
```

**Step 3. Install the plugin and work on Elixir files.** After installation, the plugin activates automatically when you work with Elixir files. It supports three extensions: `.ex` for Elixir source, `.exs` for Elixir scripts, and `.heex` for Phoenix HEEx templates.

**Step 4. Ask Claude Code about the project.** The plugin's marketplace listing offers three prompts to try:

- "Find all compiler warnings in this Phoenix project"
- "Refactor this GenServer module"
- "Explain what this Ecto changeset pipeline does"

The first asks for a search across a project, the second for a change to one module, and the third for an explanation of existing code.

While you work, the ElixirLS language server runs in the background. According to the listing, this gives Claude deeper insight into the structure of your code, its types and its potential issues.